Required callback methods, error codes and API behavior may all change from one Zoom Windows Meeting SDK version to another, so a developer needs to know which release a guide describes. For the Windows Meeting SDK documents in the partner-built Zoom plugin for Claude, that release is v6.7.2.26830. The version number, along with the warning about those three possible differences, appears in the skill named `zoom-meeting-sdk-windows`, kept in Anthropic's knowledge-work-plugins repository.